**Q: So I've added my wallets to TRES, and now people keep telling me to "run a Commit." What does that mean, and how do I do it from Claude Code?**

In TRES, a "Commit" is an on-chain data collection run. The TRES Finance plugin for Claude Code triggers one with the `tres-data-collection-commit` skill, which pulls balances, syncs wallets and refreshes on-chain data. It applies to wallets that are already onboarded, which matches your situation.

Within the plugin's onboarding flow, the skill comes in the middle of three steps. `tres-wallets-upload` onboards the wallets first, `tres-data-collection-commit` collects their data next, and `tres-asset-balance-validation` follows it to validate wallet balances.